To renew each summer camp's Claude credentials, a parent-newsletter app copies Anthropic's plain Python sample for a Linked billing refresh (Claude Platform OAuth, beta):

```python
import os
from pathlib import Path

import httpx2  # comes with the Anthropic SDK


def refresh_tokens(refresh_token: str) -> dict:
    assertion_file = Path(os.environ["CLIENT_ASSERTION_FILE"])

    response = httpx2.post(
        "https://auth.claude.com/v1/oauth/token",
        json={
            "grant_type": "refresh_token",
            "refresh_token": refresh_token,
            "client_id": "clid_01ABcDeFgHiJkLmNoPqRsTuV",
            "client_assertion_type": "urn:ietf:params:oauth:client-assertion-type:jwt-bearer",
            "client_assertion": assertion_file.read_text().strip(),
        },
        timeout=10,
    )
    if not response.is_success:
        raise RuntimeError(f"Refresh failed: {response.status_code} {response.text}")
    return response.json()
```

It reads the client assertion, a JWT from your identity provider, from the file that `CLIENT_ASSERTION_FILE` names, raises on failure, and returns the new tokens. Is it ready to ship? It has no failure handling. After a failed refresh, some retries end the camp's connection, and some failures mean pausing every customer's refreshes. Anthropic's full refresh sample handles those failures.